No card is charged from the AI conversation when a user starts buying a domain through GMO Pepabo's connector, according to the company. What the user receives in the conversation is a secure checkout link, and the payment, including 3-D Secure, is finished by the user on muumuu-domain.com. This checkout-link method belongs to the MuuMuu Domain plugin for the Muumuu Domain registration service.